**In Python, do I give Claude Tag the path to my private key or the key's contents?**

Send the contents. When adding an `oauth2_jwt_bearer` credential with the Python SDK through the Claude Tag API (beta, Claude Enterprise organizations only), read the PEM file into a string:

```python
from pathlib import Path

import anthropic

client = anthropic.Anthropic()

credential = client.beta.organization.claude_tag.bundles.credentials.create(
    "capp_011CZkZjLP1cWxj5EtMmdgbq",
    display_name="Customer records",
    allowed_hosts=["crm.example.com"],
    auth={
        "type": "oauth2_jwt_bearer",
        "private_key": Path("private-key.pem").read_text(),
        "token_endpoint": "https://login.example.com/oauth2/token",
        "issuer": "crm-client",
        "audience": "https://login.example.com",
    },
)

print(credential.id)
```

The `capp_` value is the ID of the Bundle that gets the credential, so substitute your own. The file must hold an unencrypted RSA private key. The last line prints the new credential's ID, and the request needs an Enterprise Admin API key.